**Test prompts for the SRE agent breakout**

The SRE agent breakout of Anthropic's `agent-sdk-workshop` has a default test prompt: "checkout is alerting on error rate, investigate". Three further prompts are suggested for exercising the agent on the mock incident:

- "Is there a runbook for this? Walk me through it."
- "Has something like this happened before?"
- "What would you do if the rollback doesn't fix it?"